**We have far more than 20 channels set up for Claude Tag, yet the list call gives me exactly 20. Is it broken?**

It's working as designed: list requests in the Claude Tag API (beta, for Claude Enterprise organizations) return 20 items by default. Each response includes a `next_page` value. Send that value as the `page` parameter to fetch the following batch, and keep going until `next_page` is `null`. With the previous response's value stored in `NEXT_PAGE`:

```bash
curl \
  "https://api.anthropic.com/v1/organizations/claude_tag/slack_channels?slack_workspace_id=T01ABCD2EFG&page=$NEXT_PAGE" \
  -H "x-api-key: $ANTHROPIC_API_KEY" \
  -H "anthropic-version: 2026-10-21" \
  -H "anthropic-beta: experimental-claude-tag-2026-10-21"
```

The same paging applies to `GET /slack_workspaces`, which lists your workspaces.